Short on disk space, a graduate student looked through the Claude Code folder in her home directory and found old task files, shell snapshots and backups. She wanted to know whether she had to clear them by hand.

Claude Code has a retention sweep, a cleanup governed by the `cleanupPeriodDays` setting. Version 2.1.117 extended that sweep so that it also covers three more directories:

```
~/.claude/tasks/
~/.claude/shell-snapshots/
~/.claude/backups/
```

Before that release the sweep did not reach them. Once she is on 2.1.117 or later, those folders fall under the same retention setting. The change has a second consequence for her: a file that she wants to keep should not sit in `~/.claude/backups/` or the other two folders on the assumption that the sweep skips them.